A school's technology coordinator was writing a one-page overview for staff and wanted the exact names of the functions Claude would have when working with email and calendars.

The Claude marketplace listing for the Spark plugin names 19 tools:

```
accounts, folders, emails, search, thread, attachment,
events, event, availability, contacts, team, meetings,
meeting, templates, template, draft, comment, action,
contact-action
```

Several come in plural and singular pairs, such as `events` and `event`, `meetings` and `meeting`, and `templates` and `template`. The coordinator should add two caveats from the listing: tools are discovered dynamically when Spark Desktop is running, so Claude sees what is actually available, and write and send abilities work only where a user has enabled them in Spark Desktop > Settings > AI Agents.